Once a request to Claude's `/v1/messages` endpoint reports an unfinished tool call with `status: "running"`, or uses the wait tool that Claude calls while a result is pending, two statuses apply to it. Its HIPAA status is not eligible. Its zero data retention (ZDR) status is eligible, though Covered Models carry restrictions and a message thread, which has its own retention, isn't ZDR eligible. Either trait is enough to bring the request under the data handling terms for async tools on the Messages API.